**The installer looks frozen**

Dmitri, a data analyst, pastes an install command into his terminal and presses Enter. Nothing seems to happen: no bar, no percentage. He is about to cancel and try again because he thinks the process has hung.

With Claude Code's native install, that silence is expected. The install command shows no progress while it downloads Claude Code, so Dmitri should let it run until the installer finishes. He then opens a new terminal window and checks the result there:

```bash
claude --version
```

A working installation prints a version number followed by `(Claude Code)`. If the shell instead answers `command not found` or `not recognized` for `claude`, the next step is to verify the PATH.